The Claude Cookbook example of speculative prompt caching (May 15, 2025), a pattern that warms the prompt cache while a user types, is a Python notebook. It installs the `anthropic` and `httpx` packages with `%pip install anthropic httpx`, and the kernel may need a restart afterward. It imports the asynchronous client `AsyncAnthropic` along with `asyncio` and sets the model to `claude-sonnet-5-5`.

```python
%pip install anthropic httpx --quiet

import asyncio
import httpx
from anthropic import AsyncAnthropic

MODEL = "claude-sonnet-5-5"
```